**Why a failing check under a Completed attestation cannot wait a day**

People viewing the Security posture page may see Passed for a check that is failing. The sign in Compliance API data is an endpoint entry with `status` `failed`, a `current_value`, and `null` `attestation`, seen the first time you compare a stored `completed` activity (`attested`, `changed`, or `renewed`) that was created after your first run for that organization. Flag it for review on the spot. This is row 6 of the decision table, a Look into verdict exempt from the normal wait for a repeat on the organization's next read.